**Q: Preview pages in the Code tab of Claude Desktop stopped reaching outside hosts. Built-in browser is off and our egress list is empty. Isn't empty the same as not set?**

Empty and unset behaved differently. From Claude Desktop v6.6395.0 (2026-11-17), while `builtinBrowserEnabled` was off, a `coworkEgressAllowedHosts` list other than `*` limited Code-tab preview pages to the listed hosts and loopback addresses. That included an empty list, which left previews with loopback addresses only. An unset list did not limit them, and neither did `*`.

To let previews reach a particular host under that setup, an administrator had to add it to `coworkEgressAllowedHosts`, the managed list of allowed hosts.